**What blocks an unprompted artifact update**

Any one of these makes Claude ask first or fail to update an existing artifact: you can't edit it, it belongs to another organization, it's public, or the people or organization it's shared with see every new version automatically. So does forcing over a newer version, declaring runtime capabilities, publishing supporting files to an artifact you don't own, or a page grant that reaches beyond the page, such as connector calls. With none present, a Claude Code cloud scheduled task (research preview) in Accept edits mode can republish unprompted, provided **Run now** or the schedule started the run.